A developer reading the Zoom macOS Meeting SDK docs may find advanced-feature paths both at the top level and nested deeper in the tree. These do not represent separate APIs; they are parallel documentation organization. That reading is given by the macOS versioning and compatibility reference of the Zoom plugin for Claude, a partner-built plugin in Anthropic's knowledge-work-plugins GitHub repository.